# Anthropic's Palette and Typefaces in the brand-guidelines Skill

Anthropic's GitHub repository anthropics/skills collects skills, which are folders of instructions, scripts and resources that Claude loads dynamically for specialized tasks. One of them, brand-guidelines, lives at `skills/brand-guidelines/SKILL.md` under the title "Anthropic Brand Styling". It applies Anthropic's official brand colors and typography to any artifact that may benefit from the company's look-and-feel. Its description names three occasions for use: when brand colors or style guidelines apply, when visual formatting applies, and when company design standards apply.

The palette in the skill has seven colors in two groups. Four main colors serve text, backgrounds and secondary elements. Dark, `#141413`, is for primary text and dark backgrounds. Light, `#faf9f5`, is for light backgrounds and for text placed on dark. Mid Gray, `#b0aea5`, is assigned to secondary elements, and Light Gray, `#e8e6dc`, is assigned to subtle backgrounds.

Three accent colors complete the set, and they are ranked. Orange, `#d97757`, is the primary accent. Blue, `#6a9bcc`, is the secondary accent. Green, `#788c5d`, is the tertiary accent.

Typography rests on two typefaces, each paired with a fallback, meaning a substitute font that is used when the preferred one is unavailable. Headings are set in Poppins, and Arial stands in for it. Body text is set in Lora, and Georgia stands in for it.